The canvas-design skill in Anthropic's anthropics/skills repository asks Claude to write a design philosophy, an aesthetic movement that is afterwards expressed as .pdf or .png art. To capture the visual essence, the written philosophy should say how it manifests through five aspects. They are space and form, color and material, scale and rhythm, composition and balance, and visual hierarchy.